Box is the example that the `cold-start-interview` skill of Anthropic's `legal-clinic` plugin (repository anthropics/claude-for-legal) uses to show how Claude should explain connecting a missing connector. The example phrasing reads: "Box isn't connected. In Claude Cowork: Settings → Connectors → Add → Box → sign in. In Claude Code: add the Box MCP to your config or via `/mcp`." It adds that the plugin works without Box, with the user pasting documents instead of pulling them, and that connecting it makes document pulls automatic.